Claude Platform is one of three topic areas listed for Code with Claude Tokyo, the Anthropic developer event set for 10 June 2026. It covers how teams build production-grade agents on the Claude Platform. Two groups present the material: the engineers behind the platform and the companies shipping with it.